Suppose your team uses Claude Tag in several channels and one of them carries more of Claude's assignments than the others. That busiest channel is the ideal one to think about when reviewing how the team works with Claude. The review in question is the habit checklist from the "Introduction to Claude Tag" course on Claude Academy, which asks you to answer its rows with just one channel in view.